An event planner named Olu is testing a tool server over his company's booking records. One of his test questions asks a language model to name every venue used last spring, and he worries that the names could come back in any order.

The MCP Server Evaluation Guide in the mcp-builder skill of Anthropic's anthropics/skills repository says evaluation answers must not be complex structures. That rules out lists of values, lists of IDs or strings, complex objects and natural language text. There is an exception with three conditions: the answer can be straightforwardly verified by direct string comparison, it can be realistically reproduced, and an LLM is unlikely to return it in any other order or format. Olu's venue list could be ordered many ways, so he asks instead for one value, such as how many venues were used.